**Q: Which folder do I run `docker compose down` in, and which one starts Postgres? Restoring self-hosted Claude Managed Agents after an upgrade.**

They can be different folders. Run `docker compose down` in the Compose directory where you last started the stack. After a failed redeploy, that's the old one. Run `unset CMA_SANDBOX_WORKSPACE_KEEP` beforehand, because a value in your terminal can turn idle cleanup back on.

Then go to the old Compose directory, the one for the release that the backup came from, and start the database there:

```bash
docker compose up -d --wait postgres
```

That leaves only the database running. Stay in the old Compose directory for the rest of the restore.